**A stranger files a ticket that a tool later reads**

Someone outside the company files a support ticket and slips in wording meant to steer an agent off its task. Later a ticket-reading tool returns that text to Claude as ordinary output. An email, a build log or a fetched page could carry planted instructions in the same way, since the developer doesn't control what they say. No special kind of tool is needed, because every Claude API tool that passes on such text is exposed. The term for this attack is indirect prompt injection.